**Q: What appears above the message text in a draft from /draft-response, the skill in Anthropic's customer-support plugin?**

A header of four fields: To, Re, Channel and Tone. The output template begins like this:

```
## Draft Response

**To:** [Customer contact name]
**Re:** [Subject/topic]
**Channel:** [Email / Ticket / Chat]
**Tone:** [Empathetic / Professional / Technical / Celebratory / Candid]

---

[Draft response text]
```

To holds the customer contact's name and Re holds the subject or topic. Channel offers three options, Email, Ticket and Chat, while Tone offers five: Empathetic, Professional, Technical, Celebratory and Candid. A divider line separates this header from the draft response text below it.